Anthropic's Zero Trust for AI agents guide treats an agent's decision-making as a security consideration. To make decisions, agents have to interpret instructions and choose how to accomplish their goals, and this introduces ambiguity that attackers can exploit. In the guide's words, "An instruction that seems benign to humans might be interpreted by an agent in ways that enable very different outcomes."